**Q: I set `DISABLE_TELEMETRY` for Claude Code in the claude.ai console. A few of our developers point `ANTHROPIC_BASE_URL` at their own endpoint. Are they covered?**

Possibly not. Policy delivered from the claude.ai console counts as server-managed settings, and some Claude Code sessions skip those. One such case is a developer who sets a custom `ANTHROPIC_BASE_URL` in their shell or user settings. If server-managed settings are the only place the variable lives, those sessions can keep sending telemetry.

Close the gap by delivering the variable through MDM or a managed settings file as well, which turns telemetry off on developers' machines. A `managed-settings.json` for this purpose contains:

```json
{
  "env": {
    "DISABLE_TELEMETRY": "1"
  }
}
```